**My understanding is that database connection strings and API keys should stay out of CLAUDE.md. Correct?**

Correct. Anthropic's guide to CLAUDE.md, the project context file for Claude Code, warns against including sensitive information, API keys, credentials, database connection strings, or detailed security vulnerability information. The warning applies especially if you commit the file to version control. The November 25, 2025 article explains that CLAUDE.md becomes part of Claude's system prompt, and for that reason it says to treat the file as documentation that could be shared publicly.